`event_deltas[]` is a query parameter that Claude Managed Agents session event streams began accepting on June 30, 2026. It was the opt-in for event deltas on this endpoint:

```
GET /v1/sessions/{session_id}/events/stream
```

With the parameter set, the stream delivered `event_start` and `event_delta` events. These previewed an agent message's text while it was being generated, ahead of the complete `agent.message` event.